**`/import` and `claude import` on Claude apps gateway sessions**

`/import` and `claude import` are not available when Claude Code connects through the Claude apps gateway, a self-hosted service that forwards inference to an organization's model provider. Both belong to the set of features that need feature-flag fetching. The CLI skips the flag fetch on gateway sessions, so everything in that set is turned off, and these two commands are examples of it, not the whole list.